An application starts a session using the server API key, and a teammate then selects **Sessions** in the console sidebar of the self-hosted Claude Managed Agents server to open it. Only an administrator will find it there, which also holds for the quickstart's agent and session. For agents, sessions, vaults, memory stores, and skills, everyone else is shown just what they made under their own sign-in. That limit comes from the `developer` and `user` roles, which apply in the console as they do in the API.